**ngrok plugin: listing tools**

The ngrok plugin shows twelve listing tools on its Claude marketplace page, all named with the prefix `gw_list_`:

```
gw_list_agents
gw_list_app_users
gw_list_certificate_authorities
gw_list_domains
gw_list_endpoints
gw_list_event_destinations
gw_list_event_subscriptions
gw_list_ip_policies
gw_list_ip_policy_rules
gw_list_kubernetes_operators
gw_list_secrets
gw_list_tcp_addresses
```

This is the largest group on the page, compared with five `gw_create_` tools and two `gw_get_` tools. Events are covered by two tools, one for destinations and one for subscriptions, and IP policies and their rules are likewise listed separately.